`AddSource("com.anthropic.sdk.csharp*")` adds the sources of the Anthropic C# SDK to an application's OpenTelemetry tracer provider. With those sources added, the SDK emits one span, which is OpenTelemetry's record of a traced operation, for each request that it sends. The name ends in an asterisk. Make this call on your tracer provider setup:

```csharp
.AddSource("com.anthropic.sdk.csharp*")
```